The kind of work strongly affected how much a time prompt saved in Anthropic's Claude API tests. Exam-style questions (Humanity's Last Exam) typically finished 14% sooner for 9% less. Deep-research tasks (DRACO) typically finished 47% sooner for 60% less, averaging $0.44 USD instead of $1.13 USD, though scores fell 4.1 points, with a 95% interval of 2.9 to 5.2 lower. Both results are for one Claude Opus 5.5 agent given the time-matters sentence and the elapsed-time clock, a running seconds marker.